A climbing coach named Dev has an hour of raw gym footage from a training session. Most of it is waiting around between attempts. He wants the dead time removed, a moving title at the start and smooth changes between climbs, and he would rather not make each cut by hand.

According to HeyGen's listing in the Claude marketplace, HyperFrames by HeyGen is built for this division of labor. The user brings the footage, and agents do the editing. HeyGen says the agents cut and trim the footage and add motion effects, animated titles, hooks and transitions.

For Dev, the starting material is his own recording. He adds HyperFrames to Claude with the listing's "Add to Claude" button, brings his gym footage, and lets the agents trim the idle stretches, add an animated title and place transitions between the climbs.